# New and adopt compared in WP Repo Standard

Two commands in WP Repo Standard, a Claude marketplace plugin for WordPress development, tie a repository to wordpress-plugin-boilerplate. They differ in where they begin. One builds a fresh plugin from the boilerplate, and the other changes a repo that already exists so that it meets the boilerplate's standard.

| | new | adopt |
|---|---|---|
| Command | `/wp-repo-standard:new` | `/wp-repo-standard:adopt` |
| Starting point | wordpress-plugin-boilerplate | An existing repo |
| Kind of project | A WordPress plugin | A WordPress plugin or theme |
| Listed actions | It renames everything, resets the version to 1.0.0, creates the GitHub repo, applies the protected-main settings and pushes. | It adds, among other things, ignore files, automatic versioned releases and a deploy workflow with an on/off switch. |

The actions listed for new take a project from the boilerplate to a pushed GitHub repository. The renamed plugin begins at version 1.0.0, and its main branch receives the protected-main settings along the way. The actions listed for adopt are additions to a plugin or theme repo that is already in place.

Several of these actions match features that the marketplace listing claims for WP Repo Standard as a whole, namely automatic versioned releases, a deploy switch, linked issues, a protected main and WordPress skills for Claude. Automatic versioned releases and the on/off deploy workflow are named in the description of adopt, and the protected-main settings are named in the description of new.